Twenty seconds after starting her first full batch of test prompts, Lucía sees no output and reaches for the stop button. She teaches a coding workshop and worries that the run has frozen before tomorrow's demo.

The wait is expected. She is using the Python evaluation pipeline from the Claude Academy course "Claude with Amazon Bedrock", started with this line:

```python
results = run_eval(dataset)
```

`run_eval` loops through every test case in the dataset, has each one sent to Claude and graded, and returns the list of results when the loop ends. Even with Claude Haiku, processing a full dataset can take 30 or more seconds. The course tells learners to expect this delay the first time they run the pipeline and leaves optimization techniques for later. Lucía should let the run finish and allow at least that much time in her workshop plan.